**The `srt` command**

`srt` is the command-line tool of the Anthropic Sandbox Runtime. It wraps any command with security boundaries, and the command to run is written after `srt` and its options. The `--debug` option adds debug logging, while `--settings` takes the path of a custom settings file.

```bash
# Run a command in the sandbox
srt echo "hello world"

# With debug logging
srt --debug curl https://example.com

# Specify custom settings file
srt --settings /path/to/srt-settings.json npm install
```